Kwame edits videos for a gym chain. The first clip of a new ad came back with a voice the client loves, and he needs that sound as a separate file so the next clips can copy it.

The QuickDesign skill's voice-continuity workflow pulls the audio out of segment 1 with a QuickDesign CLI command, and gives raw ffmpeg as a fallback:

```bash
quickdesign video extract-audio seg1.mp4 -o seg1-audio.mp3
# OR raw ffmpeg fallback:
# ffmpeg -y -i seg1.mp4 -vn -acodec libmp3lame -q:a 2 seg1-audio.mp3
```

Either command leaves Kwame with `seg1-audio.mp3`. He does not have to host the file anywhere himself: when `--reference-audio` is given a local path, the QuickDesign CLI uploads it automatically. That file then serves as the voice reference for the later Seedance 2.0 R2V (reference-to-video) segments.